A museum's education coordinator has already linked her team's notes app to Claude. The access is there, but she wants Claude to know the best way of working with it.

Her starting point matches the tool-first approach in Anthropic's "The Complete Guide to Building Skills for Claude," whose example is "I have Notion MCP connected." An MCP is the connection that lets Claude call a service's tools, in this case Notion's. A tool-first skill, written as instructions in a SKILL.md file, teaches Claude the optimal workflows and best practices for that connection.

In the guide's words, "Users have access; the skill provides expertise." The guide compares this to picking out a new drill at Home Depot and asking how to use it for a specific job. The coordinator's skill should describe how to work well with the tools she already has.